A parking-meter payments team files every authorization error under "fix the credentials later." One such error turns up while confirming an access record that the API had just delivered, and it deserves different handling. `axt-verify`, the open-source verifier for the Access Transparency transparency log (beta), requests an inclusion proof, the evidence that an event is committed in the signed log, for events from the Activity Feed. If that request is refused with `400`, `401`, or `403` for an event the feed served, the result is a verification failure with exit status `1`. A proof that comes back for a `leaf_index` other than the requested one fails the same way. Keep the state file and output and report it as a security finding. A key rejected before any checkpoint has verified is a separate case, exit status `2`.